The MCP Infrastructure Working Group's scope within the Model Context Protocol project includes hosting and publishing, supporting resources, and maintenance. Hosting and publishing covers websites, documentation hosting, CI/CD, deployment, package publishing access, domains, DNS and certificates. Supporting resources are compute, storage, credentials and other infrastructure that MCP needs now or adopts later. Maintenance covers monitoring, upgrades, recovery, ownership changes and the removal of unused resources.